Land surveyors at an engineering firm keep writing their own Claude add-ons, and the tools developer emails each author for a zip file because claude.ai's admin settings don't show everything inside.

The Plugins API for Claude Enterprise can fetch those files directly. Members keep their own plugins in personal marketplaces (containers of plugins), and a key with `read:plugins`, `read:org_audit` or `read:compliance_org_data` can download from them, including files that the admin settings do not show. The last scope works while the Compliance API is on.

```
GET /v1/organizations/plugins/{plugin_id}/versions/{version}/content
```

The Compliance API Activity Feed can record these downloads, but it does not guarantee a record, so the feed should not be treated as a complete download history. Claude Console organizations and those with HIPAA readiness enabled cannot use this API.